**Q: Our developers log in to everything through corporate SSO, and we'd like Claude Code's model traffic to go to our own cloud provider. Is there one thing that handles both, or do I have to stitch it together?**

The Claude apps gateway covers both needs. It's a self-hosted gateway for Claude Code, so your organization runs it. The gateway signs developers in with your identity provider (IdP), the system behind your corporate single sign-on. It also routes inference, meaning the requests to the model, to the cloud provider that your organization configures.

Once the gateway is running, developers sign in with corporate SSO through `/login` in Claude Code or from VS Code. Anthropic recommends Claude for Teams or Enterprise for most teams, but the gateway matches the combination you describe.